The first instruction of the `cease-desist` skill in the `ip-legal` plugin of `anthropics/claude-for-legal` is to load the practice profile at `~/.claude/plugins/config/claude-for-legal/ip-legal/CLAUDE.md`. If that file does not exist, or if it still contains `[PLACEHOLDER]` markers, Claude is told to stop and send the user to `/ip-legal:cold-start-interview`. The stated reason is that drafting or triaging a cease-and-desist letter depends on the user's enforcement posture, approval matrix and practice-area mix, none of which are configured yet in that case.